**An error code the handler never expected**

An insurance quote chatbot waits on slow pricing jobs and posts each outcome back to the conversation when it finishes. The developer wrote handling only for bad-request responses, and one day the delivery step crashed on a "not found" response.

The bot uses async tools, which let a tool call report its result later, on a message thread of the Claude Messages API. The async tool errors about the wait tool and about running or late results are 400 `invalid_request_error` responses. A thread adds another possibility: a request that sends a result there can also get a 404 error, `thread_not_found`. The code that delivers results should therefore branch on both statuses, reading the message of a 400 to fix the request and treating the 404 `thread_not_found` as a separate case.